**AI Fluency for Scientists (beta): size and format**

AI Fluency for Scientists (beta) is a course on Claude Academy. It is a structured program that teaches scientists how to approach their work in an AI-fluent way. The course consists of 40 lessons and takes about 3 hours in total. It is labeled as a beta, and finishing it does not earn a completion badge.